A solar installer's quoting agent once read a Claude API key from a plain file. The developer tidied up by putting the key in the platform's credential store and assumed the matter was closed.

In Claude Managed Agents (beta, header `managed-agents-2026-04-01`), that store is a vault, and the saved key is a vault credential. For a `limited` cloud sandbox, vault storage is no reason to keep a Claude API key available. If the key belongs to the session's organization (the one that runs the session) or to a trusted organization (another organization whose credentials you allow in your sandboxes), remove it anyway.

First relocate whatever still depends on it. A call whose result the agent needs mid-session belongs in a narrow custom tool that your application runs and whose input it checks. Then take the key out of the vault.